# Code review: a Claude call in a Rust helper function

A teammate submitted this function, which uses the Anthropic SDK for Rust (the `anthropic` crate, version 0.1.0 or later, in public beta) to ask Claude a question.

```rust
use anthropic::{
    Client,
    types::messages::{MessageCreateParams, MessageParam, Model},
};

async fn ask() -> anthropic::Result<()> {
    let client = Client::from_env()?;
    let params = MessageCreateParams::new(
        Model::ClaudeOpus5_6,
        [MessageParam::user("Name three sorting algorithms")],
        1024,
    );
    let message = client.messages().create(params).await?;
    println!("{}", message.text());
    Ok(())
}
```

**Imports: approved.** `Client` comes from the crate root. The three request types, `MessageCreateParams`, `MessageParam` and `Model`, come from the `types::messages` module, and the nested `use` statement reflects that split.

**Credentials: approved, with a request.** `Client::from_env()?` takes the API key from the environment variable `ANTHROPIC_API_KEY`. Please add a comment that names the variable, so that whoever deploys this knows what to set.

**Request construction: approved.** `MessageCreateParams::new` receives its arguments in the right order: a `Model` value first (here `Model::ClaudeOpus5_6`), then the messages, then the number `1024`. `MessageParam::user(...)` creates the user message that carries the question.

**Sending and reading: approved.** `client.messages().create(params).await?` sends the request and yields a message. Calling `message.text()` on that result gives the text of the response, which is all this helper prints.

**Follow-up.** The SDK is pre-release software, and breaking changes may require code updates. Keeping the SDK calls together in one small module would limit how many files such an update touches.